# Design note: how roles resolve across identity providers in Claude

**Scope.** A parent organization enrolled in centralized management can connect several identity providers, in beta on Enterprise plans and Claude Platform. Each is one single sign-on application with at most one directory, meaning the users and groups it syncs through SCIM.

**Ownership.** Identity providers and domains belong to parent owners and admins. Group-to-role mappings stay with each child organization's admins, who decide which provider a mapping applies to and can see the provider each synced group came from.

**Where mappings are made.** In a child organization's admin settings, **User provisioning** offers SCIM directory sync or just-in-time (JIT) provisioning. With **Enable group mappings** turned on, an admin selects + on a role, assigns a group, and chooses that group's identity provider. Claude Enterprise organizations alone also have seat-tier mappings, which are created the same way.

**Identity is the email address.** When one address appears in two directories, Claude treats it as one person. That person receives the highest matching role in the mappings table, no matter which directory grants it. Suppose an address is in both an Okta directory and a Microsoft Entra directory, and the Entra group maps to the higher role: the person holds the higher role. Removing the address from Okta's directory leaves any role that Entra's directory still grants in place.

**JIT follows the latest sign-in.** Under JIT provisioning, a person's role comes from the mappings of the identity provider they last signed in through.

**Implication for planning.** Admins changing someone's access under directory sync should check every directory containing the address. Under JIT, the mappings to check are those of the provider used most recently.